# Annotated snippet: turning Claude Tag error codes into operator hints

The Python function below takes the parsed JSON body of a failed request to the Claude Tag API (beta, for Claude Enterprise organizations) and returns advice. It handles changes to a Bundle, the resource that holds repositories and credentials, among other things.

```python
def hint(body):
    details = body["error"].get("details", {})
    code = details.get("error_code")

    if code in ("repository_read_only", "repository_writable"):
        return f"Send both lists, or drop {details['repositories']}"
    if code == "repository_renamed":
        return f"Resend the list using {details['current_names']}"
    if code == "credential_host_in_use":
        return f"Drop the host, or edit {details['credential_id']} in claude.ai"
    if code == "credential_read_only":
        return "Make this change in claude.ai"
    return "Look up the code, or go by the HTTP status"
```

**First branch.** The hint offers a choice because intent matters. Dropping the entries in `error.details.repositories` preserves each repository's present access level, whereas sending both `repositories` and `read_only_repositories` changes it.

**Second branch.** An added entry was a repository's former name. The response supplies the entry to substitute.

**Third and fourth branches.** Both involve read-only credentials, which can be changed only in claude.ai. `credential_host_in_use` means that your `allowed_hosts` covers a host that such a credential also covers. `credential_read_only` means that you attempted to update or delete one.

**Why it switches on the code.** Status alone is ambiguous. `credential_host_in_use` shares `409` with `credential_already_exists`. Apart from those two and `create_outcome_unknown`, which has `503`, every credential error has `400`, as do all repository errors.